# Worked example: reading a sharing update

Below is a shortened `claude_artifact_sharing_updated` activity from the Compliance API endpoint GET `/v1/compliance/activities`. The values are illustrative and several fields are left out.

```json
{
  "type": "claude_artifact_sharing_updated",
  "audience": [{"type": "organization"}],
  "previous_mode": "users",
  "previous_user_count": 4,
  "new_mode": "org",
  "previous_write_mode": "users",
  "previous_write_user_count": 2,
  "new_write_mode": "users",
  "new_write_user_count": 3,
  "previous_read_group_ids": ["rbac_group_A"],
  "previous_write_group_ids": ["rbac_group_A"],
  "read_group_ids": ["rbac_group_A"],
  "write_group_ids": ["rbac_group_A"]
}
```

Start with the read axis. `previous_mode` and `new_mode` take `owner`, `users`, `org` or `public`, the last meaning anyone on the internet. Here viewing widened from `users` to `org`. The earlier count of 4 is usable because the earlier mode was `users`. A `new_user_count` would carry no meaning under `org`.

Next comes the write axis, where the modes are `owner`, `users` or `org`. It stayed at `users`, so both counts apply: the explicit write allowlist grew from two accounts to three.

The `audience` entry `organization` means the owning organization can see the artifact. The other possible entry types are `users`, for an explicit allowlist, and `anyone_with_link`, which includes anonymous viewers on the open internet.

Last are the admin-managed groups. `rbac_group_A` appears in both read and write lists because edit access implies view access. Its presence after the change doesn't signal a new grant: the after-change lists show standing grants on every sharing update of an artifact shared with groups. The previous lists match, so no group grant changed.